A newly hired employment attorney inherits a queue of pending offers and wants to know what ground an automated first pass will cover, so he can see what remains for him.

The hiring-review skill, part of the employment-legal plugin in Anthropic's claude-for-legal repository, names four items for Claude to check:

- jurisdiction, meaning where the person will work;
- classification, meaning exempt or non-exempt;
- restrictive covenants, such as non-competes and non-solicits;
- background check compliance.

The skill then tells Claude to flag anything that hits the jurisdiction-specific escalation table. The plugin builds that table during its first-run interview, `/employment-legal:cold-start-interview`, which asks which states and countries have employees and reads the handbook and three recent termination memos. The attorney's part stays the same under the plugin's design: a lawyer reviews, verifies and decides.